Requesting zero data retention (ZDR, which here means Anthropic's Legacy ZDR arrangement) starts with a different contact on each platform. For the first-party Claude API at `api.anthropic.com`, the request goes to the Anthropic sales team through `https://claude.com/contact-sales`. Claude Platform on AWS customers ask their Anthropic account representative, who can have ZDR enabled. Once in place, ZDR keeps prompts and responses from being stored at rest after the API response is returned, except where needed to comply with law or combat misuse.